Where do the skills, agents, hooks, and MCP server definitions of a Claude Code plugin belong? Their locations are not up to the author. Each component type has a set place, such as `skills/` or `agents/`, and those paths start from the directory handed to `--plugin-dir`. That directory is called the plugin root. Creating every possible location is unnecessary; include just the ones for components the plugin actually has.